For Claude Fable 5.1, getting progress updates is a two-step prompt change. A progress update is a message that tells the user how the work is going, and this model tends to write few of them during long tool-calling turns. First, go through the prompt and remove any instruction that holds updates back. Second, add an explicit request for updates. Both steps belong to the fix: clear away the restriction, then ask.